A purchasing agent needs a four-year-old price quote. He can see the email in Outlook, but Claude finds nothing, although it finds other messages that he archived. The explanation is that two things are called an archive. Claude's Microsoft 365 connector can search every folder in the primary Outlook mailbox, including its Archive folder. It doesn't search the separate Online Archive mailbox, also called the In-Place Archive, so messages that a retention policy has moved there won't appear in results. His quote was moved by such a policy. He has two ways to work with it: move the message back into a folder in his primary mailbox, where Claude can search it, or open it in Outlook and paste the content into the chat.